The built-in agent toolset of Claude Managed Agents (beta) holds eight tools. `bash` runs bash commands in a shell session. `read` and `write` read and write files on the sandbox filesystem, while `edit` performs string replacement in a file. `glob` does fast file pattern matching with glob patterns, and `grep` searches text with regex patterns. `web_fetch` retrieves content from a URL, and `web_search` searches the web; these two are not available on Amazon Bedrock.